For a month, Hannah polished an onboarding guide in a Claude project that only she could open. Now it's finished and the whole nonprofit should be able to use it, and she is wondering whether she has to build it again from scratch.

She can change the project's visibility instead. On a Team or Enterprise plan, the person who created a Claude project can switch it between private and public at any time:

1. Open the project.
2. Click the "Share" button to the right of the project name.
3. Under General access, click "Only people invited" and select "Everyone at [your organization]."

The project is now public, meaning everyone in the organization can view and use it. This assumes public projects are enabled for the organization. To reverse the change, Hannah clicks "Everyone at [your organization]" under General access and selects "Only people invited."